An online-course quiz builder switched its identity provider from `RS256` to `PS256` signatures and left the published key file alone. The developer wants to know what `auth.claude.com` will check before the change ships.

Claude Platform OAuth (beta, subject to change) ties each client assertion, the JWT that authenticates the app, to the issuer's JWKS, its published set of keys. The assertion header's `kid` (key ID) must name a key in that set. If the named key declares an `alg`, it must be the algorithm that signed the assertion. Here the key still declares `RS256`, so a `PS256` assertion breaks the rule even though both algorithms are allowed, and the key entry needs updating.

While editing the file, she confirms that every signing key has a `kid`. One key without it makes the whole set unusable.